Which number should the customer read out? Ricardo Mensah, a front-end developer at an online furniture shop, is building the page where shoppers get a code for a support agent. He sees one PIN in a backend record and another arriving from the browser SDK.

For Zoom Cobrowse, the Zoom plugin's Cobrowse runbook (in the anthropics/knowledge-work-plugins repository) names a single source of truth. The customer SDK event `pincode_updated` is to be the only user-facing PIN, and the agent must join with that same value. Provisional or debug PIN values held in backend records should not be shown.

Ricardo should therefore display only the PIN that `pincode_updated` delivers and keep the backend value off the page. Getting this wrong commonly surfaces as `Pincode is not found`, error `30308`.